**Am I right that the Ando plugin has a skill that goes past planning and will actually send follow-up messages after a discussion?**

You're right, with the condition that it drafts and sends agreed coordination messages. The skill is `ando-coordinate-work`, included in the Ando team messaging plugin on the Claude marketplace. Its main job is turning Ando discussions into next steps, owners, and tasks. The listed uses are planning follow-ups, tracking commitments, updating existing work, and drafting and sending those agreed coordination messages. After a discussion in Ando, for instance, a team could use it to set out the tasks and who owns each one, then send the message the team agreed on.